A technical writer used to friendly tutorials drafts instructions for a Claude Code plugin skill. Nearly every line begins with "You should." Is that the right voice?

The plugin-dev plugin's skill-development skill says it is not. The entire skill should be written in imperative/infinitive form, meaning verb-first instructions, and not in second person. The language should be objective and instructional. Its own comparison:

- Preferred: "To accomplish X, do Y"
- Avoided: "You should do X"
- Avoided: "If you need to do X"

The stated reason is that this maintains consistency and clarity for AI consumption; a skill's reader is another instance of Claude. To fix the draft, the writer removes "you" from each instruction and leads with the action or its goal.